Chats and sessions in Claude that are outside any project can still be labeled with an organization's code, such as a client-matter number, if an Owner lets people do so. The permission rests with the Owner role of the organization. It is one of the options in Project tags, Anthropic's tagging feature for eligible Claude Enterprise organizations.